**Q: Where does tfcompat get its test configurations? Nobody hand-wrote one for every attribute of the Anthropic provider, surely.**

They come from a search step. `tfcompat`, in anthropics/terraform-provider-anthropic, compares a provider built from checkout OLD with one built from NEW. It proposes configurations from OLD's schema and keeps the ones OLD accepts. The search continues until every path is set in at least one configuration and every optional path is absent from at least one. Values come from three places: attribute descriptions, where the tool picks up quoted literals, numbers, `Available values`, and file paths; OLD's error messages; and edge-case probes.